**What caption styles does `quickdesign video subtitle` offer, and which do I get if I choose none?**

The QuickDesign CLI's subtitle command has five style presets, selected with `--style`: `default`, `tiktok`, `minimal`, `karaoke` and `reels-pop`. Leaving `--style` out gives you `default`.

That preset sets bold white Montserrat at size 65, with a yellow highlight and a 2 px black stroke (the outline around the letters). Captions sit at the bottom of the frame, show 5 words per line, and have animation turned on. The quickdesign skill in anthropics/claude-plugins-community describes `default` as "Balanced, readable, works for most content" and calls it a good baseline for talking-head, narration and mixed content.